**Flutter Zoom Video SDK: what gets called first?**

`initSdk(initConfig)`. In the lifecycle that the Zoom plugin recommends for Flutter Video SDK apps, SDK initialization is step one, and it takes an `InitConfig`. The Zoom plugin is a partner-built Claude plugin in Anthropic's knowledge-work-plugins repository on GitHub. Its recommended sequence places initialization ahead of both listener registration and the session join, so the opening of the flow reads:

```text
-> initSdk(initConfig)
-> register ZoomVideoSdkEventListener
-> joinSession(joinConfig)
```

Media helpers, event handling, leaving and cleanup all come later in that workflow.